A museum's audio-guide bot, written in Python for Claude Opus 4.1, plays a clip when the model calls a tool with a gallery name, matched by exact string comparison. It also assumes every response ended normally. Both assumptions need attention before it runs on Claude Fable 5.2.

Code coming from Claude Opus 4.1 or earlier must handle two stop reasons, the values that say why a Messages API response ended: `refusal` and `model_context_window_exceeded`. The bot needs a branch for each.

String parameters in a tool call can also end in newlines, so exact matching must allow for them:

```python
if gallery.rstrip("\n") == "Ancient Egypt":
    play_clip("egypt")
```

Here `gallery` is the string from the tool call and `play_clip` is the bot's own function. Without the trim, a value of `"Ancient Egypt\n"` from `claude-fable-5-2` would match nothing.